Differences in the wrapper or API from one version to another are covered by a fallback path in one of the Zoom Meeting SDK scenarios for Unreal. That same scenario has learners entering through an Unreal experience, with Blueprint used to keep session controls and overlays simple. It is Scenario 3, the training/education simulation, in the Unreal Meeting SDK skill of the partner-built Zoom plugin for Claude, kept in the knowledge-work-plugins GitHub repository.